Five outcomes make an adverse event or suspected adverse reaction "serious": a congenital anomaly/birth defect; a persistent or significant incapacity or substantial disruption of the ability to conduct normal life functions; inpatient hospitalization or prolongation of existing hospitalization; a life-threatening adverse event; and death. The view of either the investigator or the sponsor that the event resulted in one of them is enough. This test comes from the drug regulations at 21 CFR 312.32(a) and serves as the example SAE definition in the NIH/FDA clinical protocol template of the clinical-trial-protocol skill (Anthropic's anthropics/healthcare repository).